**Q: How many tools does NumbersGame Ramp expose to Claude? Names?**

The NumbersGame Ramp plugin, a read-only Claude plugin that lets accounting firms read clients' Ramp data, lists 16 tools. Six of them are:

```
list_ramp_businesses
list_ramp_entities
ramp_find_unsynced_bills
ramp_explain_unsynced
ramp_find_problems
ramp_spend_summary
```

Naming differs slightly within the set: `list_ramp_businesses` and `list_ramp_entities` begin with `list_ramp_`, while the other 14 tools begin with `ramp_`. The ten tools not shown above are search and lookup tools, such as `ramp_search_bills`, `ramp_get_bill` and `ramp_list_gl_accounts`. The plugin as a whole never creates, approves, pays or changes anything in Ramp.